An engineering manager writes to her company's Claude administrator, Joon: "You said setup got stuck yesterday. Where can I see what went wrong?" Joon had been enabling PR Steward, the Claude feature that watches GitHub pull requests, and the manager has been searching GitHub for an explanation.

Messages that come up while you set up PR Steward appear on the **Claude Ship** page, at https://claude.ai/admin-settings/claude-ship. Examples include **The GitHub connector is not enabled for your organization.**, **PR Steward isn’t available for your organization.**, and **PR Steward is on but not watching any repositories yet.** A missing repository also shows up there, in the list that appears when you click **Add**.

These setup messages differ from the comments that PR Steward posts on a pull request when it can't start, stops, or pauses. Joon points her to the **Claude Ship** page.